**`/mcp` in an unattended background session**

*What happens when `/mcp` or `/install-github-app` runs in a Claude Code background session and nobody is attached to it?*

The request waits for you in the agent view. Claude Code 2.1.216, released July 20, 2026, changed background sessions so that `/mcp` and `/install-github-app` park a "needs input" request in the agent view when no client is attached. The change named those two commands, and it applied under two conditions: the session is a background session, and it has no client attached at that moment. If you ran either command this way and want to know where it went, look in the agent view for the parked "needs input" request.